**I thought `end_turn` meant no tool calls. How can a Claude message have both `end_turn` and a `tool_use` block?**

It can happen after a model fallback that follows a refusal. The message finishes with `stop_reason` `end_turn`, yet its content may still hold the `tool_use` call from the model that refused. That leftover call shouldn't be executed. In a streaming beta tool runner loop in the Claude TypeScript SDK (`client.beta.messages.toolRunner`), test for the combination after each turn and break:

```typescript
const message = await messageStream.finalMessage();
const hasToolUse = message.content.some((b) => b.type === "tool_use");
if (hasToolUse && message.stop_reason === "end_turn") break;
```

`messageStream` is the per-turn stream from the runner's outer `for await` loop, and the `break` leaves that loop.